**I've shipped a few simple Claude integrations and now need to orchestrate several steps. Does Anthropic's API course get into architecture, or does it just say "build an agent"?**

Architecture has its own part in the Claude Academy course "Building with the Claude API". "Agents and workflows" teaches architecture patterns for autonomous AI systems: parallel execution (also called parallelization), operation chaining and conditional routing. Effective debugging strategies are taught there as well. Agents are not the only design on offer, since the course covers how to design both deterministic workflows and flexible agent systems. That makes it relevant whether your multi-step process needs a fixed sequence or more flexibility. Note that the course is labeled as retiring soon.